**Q: Exact call for schema-based extraction in the Cookbook knowledge graph guide? Which argument takes the schema, and where's the result?**

The schema goes in `output_format`, and the typed result is in `response.parsed_output`. Here is the function from "Knowledge graph construction with Claude" in the Claude Cookbook, written for the Anthropic Python SDK:

```python
def extract(text: str) -> ExtractedGraph:
    response = client.messages.parse(
        model=EXTRACTION_MODEL,
        max_tokens=4096,
        messages=[{"role": "user", "content": EXTRACTION_PROMPT.format(text=text)}],
        output_format=ExtractedGraph,
    )
    return response.parsed_output
```

`client` is `anthropic.Anthropic()`, and `EXTRACTION_MODEL` is `"claude-haiku-5-5"`. `EXTRACTION_PROMPT` is a string template with a `{text}` placeholder for the document. `ExtractedGraph` is a Pydantic model containing a list of entities and a list of relations, so the caller can read `.entities` and `.relations` on the returned object.